**My Python wrapper retries every exception from Claude fast mode calls the same way. A reviewer called that wrong. How should it branch?**

Split errors three ways. Fast mode is Claude's `speed="fast"` option, and only rate limits call for dropping it.

```python
client = anthropic.Anthropic()


def create_message_with_fast_fallback(max_retries=0, max_attempts=3, **params):
    try:
        return client.with_options(max_retries=max_retries).messages.create(**params)
    except anthropic.RateLimitError:
        if params.get("speed") == "fast":
            del params["speed"]
            return create_message_with_fast_fallback(max_retries=max_retries, **params)
        raise
    except (
        anthropic.APIStatusError,
        anthropic.APIConnectionError,
    ) as error:
        if isinstance(error, anthropic.APIStatusError) and error.status_code < 500:
            raise
        if max_attempts > 1:
            return create_message_with_fast_fallback(
                max_retries=max_retries, max_attempts=max_attempts - 1, **params
            )
        raise
```

A `RateLimitError` on a fast request retries at standard speed; on a standard request it is raised. Other status errors below 500 are raised at once. Connection errors and statuses of 500 or higher are resent unchanged until `max_attempts`, 3 by default, is used up. Dropping to standard speed misses the prompt cache.